Leaving an AI policy unchanged creates a material misrepresentation in two situations. In the first, an output such as an impact assessment contradicts something the policy commits to. In the second, an approved use case both lacks any policy coverage and affects external parties. A gap of either kind is labeled a REQUIRED update under the policy-monitor skill, which belongs to the ai-governance-legal plugin in anthropics/claude-for-legal.